**How long can a Bedrock agent's system prompt and description be? Also, how do I remove them?**

For Claude Managed Agents on Amazon Bedrock (beta), the Update Agent endpoint accepts up to 100,000 characters in `system`, the system prompt, and up to 2,048 characters in `description`.

Both fields are optional strings that follow the same pattern. Leave one out of the request body and the agent keeps its current text. Send null and the field is cleared. This body removes both at once:

```json
{"system": null, "description": null}
```

The two are independent, so a request that sends only a new `system` string leaves the description exactly as it was.